# How to lock down Claude Code in CI with dontAsk mode

Claude Code's `dontAsk` permission mode fits CI pipelines and restricted environments, where you define in advance what Claude may do.

1. **Pre-approve the tools the job needs.** Add `permissions.allow` rules to your settings. Most calls that these rules approve will run, and so will most calls that a `PreToolUse` hook approves.

   ```json
   {
     "permissions": {
       "allow": ["Bash(npm test)"]
     }
   }
   ```

2. **Skip rules for approval-free actions.** Anything that needs no approval in Manual mode (config value `default`) still runs, for example file reads inside your working directories and read-only Bash commands.

3. **Start the session in the mode.**

   ```bash
   claude --permission-mode dontAsk
   ```

   The status bar reads `⏵⏵ don't ask on` while the mode is active.

4. **Expect denials in place of prompts.** Claude Code automatically denies each tool call that would otherwise have asked you.

5. **Check your installed mods.** A mod you installed can still approve some of the calls that `dontAsk` would deny. A mod can also make tool calls itself, and `dontAsk` is not a dependable way to stop those.

6. **Don't assume the setting reaches the cloud.** Cloud sessions silently disregard `defaultMode: "dontAsk"` in settings files, as they do `defaultMode: "bypassPermissions"`. They begin in whichever permission mode the mode dropdown shows.